**Copied a thinking config from another service and now get a 400**

*Their code works. Mine returns `invalid_request_error` from the Claude API, ending like this. Has the field been removed?*

```text
block_binding: Extra inputs are not permitted
```

The field exists, but it's a beta control. The Claude API returns that error when `thinking.block_binding` arrives without the `thinking-binding-controls-2026-08-01` beta header, so check whether you copied the request body and left the header behind.

There are three ways out: add the header, turn thinking on, or remove the field. If you keep it and call Claude Sonnet 5.5 or Claude Haiku 5.5, use `thinking: {"type": "adaptive"}`, the only thinking setting that `block_binding` works with on those two models.